A systems administrator runs Claude Code sessions on her university lab's servers, with one script standing in for git and another that launches sessions. Before updating, she wants to know what those scripts must permit and what new health options exist.

Claude Code 2.1.341 added `--health-host 127.0.0.1` and a `/readyz` page on the orchestrator to the self-hosted runner.

It also changed the git commands that start a session. A `git` wrapper must allow new ones, such as `symbolic-ref`, `for-each-ref`, `version` and fetches into `refs/worktree/`.

Sessions with very long tool lists start differently too. For those, a wrapper script must pass on these three items:

```
--session-args-file
--sdk-url
CLAUDE_CONFIG_DIR
```

The wrapper must also start version 2.1.341 or newer.